An IT administrator at a logistics firm is asked to prepare a laptop so that a colleague can try Anthropic's spreadsheet agent demo. She wants a list of what the working environment consists of before she touches the machine.

The agent in question is the Excel demo agent in the `excel-demo/agent` folder of the anthropics/claude-agent-sdk-demos repository, a Claude Agent SDK demo. Its setup includes three things:

- Python 3.13.5
- LibreOffice, which is used for formula recalculation
- A Python virtual environment with the required packages

LibreOffice belongs on her list because the agent's xlsx skill, the set of files that gives it spreadsheet abilities, recalculates formulas through LibreOffice. The virtual environment is an isolated set of Python packages, and in this demo it sits in `.venv` inside the agent folder.